# Troubleshooting: Connect opens a browser instead of the account picker

**Applies to:** the Microsoft 365 connector in Claude Desktop, Claude for Government.

**Symptom.** A member opens **Plugins > Connectors** (**Customize > Connectors** on earlier versions), selects **Connect** for **Microsoft 365**, and the default browser opens for the Microsoft work account sign-in.

**Cause.** The operating system's account picker belongs to brokered sign-in and appears only on devices that meet its requirements. Claude Desktop falls back to the browser automatically when the broker is unavailable.

**When it matters.** A Conditional Access policy that requires a compliant or managed device needs a device-identity claim in the sign-in. The broker supplies one directly. A browser supplies one only if it is integrated with device identity, such as Microsoft Edge signed in with the work account on an Entra-joined Windows device, or a macOS browser with the Enterprise SSO integration deployed.

**Checks.**

- The Entra app registration has the broker redirect URIs, and **Allow public client flows** is **Yes**.
- A Windows device is Entra joined, Entra hybrid joined or Entra registered.
- A Mac is enrolled in device management and registered in Entra ID. It has **Intune Company Portal** installed, and device management has deployed an **Extensible SSO** configuration profile of type **Redirect** pointed at the Microsoft Enterprise SSO plug-in.

**Related behavior.** Sign-in tokens are stored encrypted on the device and survive restarts, so members are not prompted every session. **Disconnect** deletes them from the device. On the brokered path, the work or school account is managed by the operating system and stays, so the next **Connect** shows the account picker.